**The "Start the old server" step when pauses must survive**

"Start the old server" is the step of the database restore procedure for self-hosted Claude Managed Agents at which you stop if you want to keep agents paused. Follow the procedure up to that step and do not run it. Start only the servers next, with no sandboxes. One check comes before that start: if you have rotated the encryption key since the backup was taken, give your server both keys.